The employment separation demand skeleton in the `/demand-draft` skill (litigation-legal plugin, Anthropic's claude-for-legal repository) has eight parts and is used when no seed doc exists. It opens with the ex-employee relationship and dates of employment, then the post-employment obligations breached (confidentiality, non-solicit, non-compete, IP assignment), citing the agreement. The specific conduct alleged comes next. The demand is to cease, return property/IP and confirm compliance, with non-disparagement reinforcement if applicable. Consequences are litigation, injunctive relief and fee-shifting if the agreement provides it. An offer of informal resolution appears if strategically appropriate, followed by a preservation demand and a signature block.